**Two rounds of summarizing, one accumulated subtraction**

Suppose an agent's code removes 30,000 tokens' worth of messages in one cleanup and another 25,000 in a later one, under a 128,000-token allowance. After the second cleanup the spent figure is 55,000, so 73,000 is the value to send. The messages that survived and the summary now sitting in the history add nothing to the 55,000, since the Claude API server counts whatever is still being sent. The 73,000 goes in `task_budget.remaining`, part of the advisory task budgets beta enabled by `task-budgets-2026-03-13`.